Twice last quarter, a product counsel at a payments startup learned about a feature only when an engineer asked for sign-off two days before it shipped. She wants earlier warning without reading every ticket herself.

The launch-watcher agent is written for that problem. It is defined in `product-legal/agents/launch-watcher.md` in Anthropic's claude-for-legal GitHub repository and belongs to the Product Counsel Plugin, a set of product legal workflows such as launch review and marketing claims review. The agent monitors the company's launch tracker, either Jira or Linear, and surfaces upcoming launches that likely need legal review. Its stated purpose is to keep product counsel from being blindsided when a launch shows up two days before ship date with no legal review. The list is filtered by the plugin's risk calibration table, so only launches that actually need a look come through.